**Questions and answers on Claude prompt caching thresholds**

*Do newer Claude models always cache shorter prompts?*

No. The minimum cacheable prefix, meaning the shortest prefix that a `cache_control` marker will store, has moved both up and down. Opus 4 needs 1024 tokens, Opus 4.5 and Opus 4.6 need 4096, and the newest models need 512. A 3K-token prompt shows the effect: Claude Opus 5, Opus 4.8 and Sonnet 4.6 cache it, whereas Opus 4.6 and Haiku 4.5 silently do not.

*Why did cache entries appear after moving from Opus 4.8 to Claude Opus 5?*

Opus 5 has half the minimum, 512 tokens in place of 1024. Marked prompts that used to be too short now qualify, and no code change is required.

*Does the minimum change with the cloud platform?*

A model's minimum applies wherever that model is available. Amazon Bedrock users have one more place to look: AWS's prompt caching documentation is the reference for per-model minimums, failure behavior and usage-field names on Bedrock.

*How many requests must share a prefix before caching saves money?*

That depends on the TTL (how long the entry lives) and on the model's read price. Consider a model whose reads cost about 0.1× base input, such as Opus 4.8. Under the 5-minute TTL, one write and one read come to 1.25× + 0.1× = 1.35×, below the 2× that two uncached requests cost. Under the 1-hour TTL, it takes three requests: 2× + 0.2× = 2.2×, compared with 3× uncached.

*Do those sums hold for every model?*

They do not, because read prices differ. Claude Opus 5.6, Opus 5.5, Sonnet 5.6 and Sonnet 5.5 read at 0.05×, and Fable 5.2, Mythos 5.2, Fable 5.1 and Mythos 5.1 at 0.025×. Substituting the lower rate moves the break-even figures proportionally.